**If I ask Claude Code in the terminal to edit my code, do I need to give it the file path? And will I see what it changes?**

A path isn't required for a request like this one:

```text
add a hello world function to the main file
```

Claude Code locates the appropriate file on its own and shows you the change. If it asks before making the edit, select **Yes** to approve it. Don't count on a prompt every time, because the session's permission mode, the setting for which actions Claude can take without asking you first, determines whether an approval appears.